Playbooks are a feature of Spellbook, the legal AI product built on Claude, that turn contract reviews into enforced policy. An in-house legal team codifies how it reviews master service agreements and NDAs (non-disclosure agreements), including what it negotiates and what it concedes. Spellbook's agents then apply that standard to every contract that follows, according to Anthropic's case study on the company.